A new parent, Jamal, types "find weekend farmers markets near me" into the Claude app without naming his town. The answer lists places in his area, and he is curious how Claude knew where to look. The request was handled by web search, the feature that lets supported models such as Sonnet 4.6 pull current information from the internet. When responding to a request for localized results, Claude may use the person's location, which is inferred from their IP address. That explains the nearby listings. Later, when he plans a visit to his sister, Jamal writes the name of her city into the prompt so the request states which place he means. Where a toggle exists, web search is switched on under the "+" button in the chat window.